**Reference card: names and numbers for operating scheduled deployments**

This card covers self-hosted Claude Managed Agents, where a scheduled deployment starts an agent session at set times. Access to the product is requested from your Anthropic account team; members of a Claude Console organization that has it sign in to the Claude Console and switch to that organization.

| Name | Where it appears | Use |
| --- | --- | --- |
| `created_by_ids[]` | Query parameter when listing scheduled deployments | Filters by a creator's percent-encoded subject |
| `subject_claim` | Server setting | Names the claim used as the subject in place of `sub` |
| `managed-agents-2026-04-01`, `self-hosted-2026-12-01` | Betas | Both are needed, or the list contains everyone's deployments |
| `CMAScheduledRunsMissed` | `monitoring/prometheus-alerts.yaml` in the release archive | Alerts when a scheduled run starts no session; metrics must already reach Prometheus |
| `deployment_id` | Server log | Identifies the deployment behind the alert |
| `skipped a deployment's scheduled runs` | Server log | Marks skipped runs |
| `scheduler.max_concurrent_turns` | Server setting | Raise it, or add a server, when busy servers often delay runs |

After filtering by creator, check the creator on each result before archiving anything.

The time limits are these:

- **30 minutes** is the longest a run yields to people's messages when every server is busy. It then starts, and several due times within that wait collapse into one run.
- **2 minutes** separate retries after a temporary error such as a rate limit, for up to **an hour**. Schedules that run more often than hourly are never retried.
- **Under an hour late** is the condition for starting the latest missed run after every server was down. Earlier missed runs don't start.